**Q: Which retention rules cover what passes between Claude and a remote MCP server? Just the results, or the tool descriptions too?**

Both fall under Anthropic's standard data retention policy. With the MCP connector, the beta feature that links the Messages API to remote Model Context Protocol (MCP) servers through `mcp_servers`, data exchanged with those servers is retained according to that policy. This includes the tool definitions a server provides and the execution results its tools return.

Zero data retention (ZDR) arrangements don't change this, because the MCP connector is not covered by them. If you attach, say, a Jira MCP server, its tool definitions and the results of a search for open bugs are retained under the standard policy.